After harvest, a corn farmer looks at the stalks and leaves left in his field and wonders how that leftover material could take carbon out of the air for good.

Charm Industrial, a carbon removal company profiled in an Anthropic case study, works from exactly that kind of material. Plants capture carbon from the air as they grow, so agricultural and forestry residues hold it. Corn stover is one example, and thinnings from wildfire mitigation are another. Charm feeds this biomass into specialized fast pyrolysis machines, which turn it into a stable, carbon-rich bio-oil. The bio-oil is then stored permanently in underground wells, with oversight from the Environmental Protection Agency. The carbon therefore moves from the air into the plant, from the plant into the oil, and from the oil underground.